**Troubleshooting: a retried continue request on a message thread returns 400**

*Context.* An agent uses message threads, the beta Messages API feature (header `message-threads-2026-08-12`) in which each turn sends only new messages and points at the prior response through `previous_message_id`. A connection dropped mid-request, the agent resent the same continue request, and the retry failed.

*If `error.details.error_code` is `thread_continue_in_flight`.* A different continue request from that response `id` hasn't finished. Usually it is the agent's own first attempt. Wait for it to complete and continue from the `id` of the response that it produces. The alternative is to replay, meaning to send the full conversation in a new create request with `"thread": {"type": "create"}`.

*If the code is `thread_already_continued`.* A response `id` is good for one continuation only, and this one has been used. When the agent has the thread's newest response, it should continue from that `id`. When the dropped connection meant the response never arrived, replay. No API lists or reads threads, so the server-side thread can't be inspected to find the missing `id`.

*If the retry returns 404 `thread_not_found` instead.* The API can't continue this thread, so resend everything in a new create request.

*What the failed retry cost.* These errors are raised before the model is called, so the rejected retry used no tokens. The thread is untouched and its expiry time did not move. For logging, note that both 400 errors have `error.type` `invalid_request_error`, while the 404 has `not_found_error`. Because the two 400s share a type, `error_code` is the field that tells them apart.